**I've just taken over our Claude user profile setup across Bedrock and Google Cloud. Which link changes mean I have to go to someone at Anthropic, and who?**

Go to your Anthropic account team for two changes that the Verification Portal won't make. One is moving an AWS account or Google Cloud project that's already linked to one organization over to a different organization, because the portal refuses anything linked elsewhere. The other is linking more accounts or projects than the portal's limit allows.

A link ties an account or project that sends user profile IDs, on Amazon Bedrock or Claude Models on Google Cloud (Google managed), to the organization that creates your user profiles. You can't unlink one yourself.